# Timeline: One Student Error through the k12-check-for-understanding Build

The `k12-check-for-understanding` skill in Anthropic's anthropics/k12-teacher-skills repository has Claude carry each prioritized math error from planning to the teacher guide. The stages below follow one error, adding denominators along with numerators. The fractions are illustrative.

**Before any item exists.** Claude draws on the errors prioritized in `references/learning-commons-kg.md` and fills in an internal table, which appears in neither output file:

```
| Error pattern | Prerequisite gap or on-grade? | Stem feature needed |
|---|---|---|
| [pattern] | [which] | [what must appear in the stem] |
```

The order matters because a distractor (a wrong choice) made up after the stem, or question text, is merely wrong, not plausible, and separates no students.

**While drafting choices.** The error becomes one distractor, placed where a real student's reasoning lands on the stem's numbers. For 1/4 + 2/4, adding both parts gives 3/8. The full set needs at least one prerequisite-gap distractor and at least one on-grade one, and the key must not be recognizable by format, length or specificity.

**While writing teacher notes.** The choice gets its own row, phrased as what the student writes, draws or circles. "Adds the denominators as well as the numerators" qualifies, whereas "doesn't understand fraction addition" is an inference and does not.

**While routing.** The row names its next step as a prerequisite gap (prior-grade content not yet secure) or an on-grade confusion (the standard's own demand), then gives a specific sub-skill, representation or task type. A prerequisite gap must cite a prior standard code, never "review earlier work."

**After the files are written.** Whether the error really arrives at its distractor is checked under `references/verification.md`.